**Allow once** is the option to select when Claude asks to make a change through the Google Calendar connector, such as adding or deleting an event, and you want to approve it. Read the request first. The approval covers that change only, and Claude asks again next time. It differs from **Always allow** in the connector's **Tool permissions**, which lets Claude use a tool without asking until you select **Needs approval** again.